Priya runs IT for an engineering firm whose network blocks `downloads.claude.ai`. Her developers want Claude to work on code that lives on a shared Linux build server, and she assumes she must open a firewall exception for both the laptops and the server.

She doesn't need one if she deploys Claude Desktop on third-party (3P) with the offline installer, the larger package built for networks that can't reach that address. Her developers then use an SSH remote session, in which Claude Desktop connects to a host over SSH and puts the programs it needs there. With the offline installer, neither the laptop nor the host needs to reach `downloads.claude.ai` to set up a Linux host.

This covers Linux hosts only, not macOS or Windows hosts. The Linux server still has to reach the firm's inference endpoint and, if one is configured, its OTLP collector.